# Worked Example: Sweeping tau2-bench Airline with Claude Code

An attendee arrives at the "Picking the Right Model" Code with Claude workshop without an evaluation suite. She follows Option B, which substitutes the airline domain of Sierra's tau2-bench and sweeps it across models, thinking and effort using the `eval-audit-and-sweep` skill.

First she opens Claude Code in the workshop folder and pastes the install prompt:

> Read TAU_BENCH_SETUP.md and follow the instructions in the file.

When the smoke test has passed, she changes directory:

```
cd tau2-bench
```

She opens Claude Code there and pastes the second prompt:

> Use the eval-audit-and-sweep skill. Skip the audit for now and do a sweep for this eval (taubench airline).

The prompt says nothing about tasks, patches or plots, because the skill's companion file, `references/tau2-bench.md`, already supplies those details.

**Tasks.** The benchmark has 50 airline tasks, but the workshop runs only 20 to save time. They form a difficulty-stratified subset, ranked by the Haiku baseline pass rate over 3 trials. The companion file tells Claude which 20 `--task-ids` to use.

**Patch.** The file also identifies exactly where to patch `llm_agent.py` so that `thinking` and `output_config.effort` are injected through environment variables.

**Measurements.** Claude is told how to read four values from `results.json`: pass rate, `agent_cost`, output tokens and generation time.

**Plots.** Finally, the file describes how to emit three images: `sweep_tokens.png`, `sweep_cost.png` and `sweep_latency.png`.